Having already set up several MCP servers in his project's `.mcp.json`, Rafael now wants to move one into a Claude Code subagent's definition. He wonders whether he must learn a new format, and whether only local command-line servers are accepted there.

No new format is needed. Inline definitions in a subagent's `mcpServers` frontmatter field use the same schema as server entries in `.mcp.json`. Each one is keyed by the server name, with its settings nested beneath. Four types are supported: `stdio`, `http`, `sse`, and `ws`.

A `stdio` server looks like this in YAML:

```yaml
mcpServers:
  - playwright:
      type: stdio
      command: npx
      args: ["-y", "@playwright/mcp@latest"]
```

The key `playwright` is the server name. Rafael carries over the same fields from his `.mcp.json` entry. For an agent file in the project's `.claude/agents/`, the server loads only once he trusts that folder.